**Letting one repository, and only that one, sign in to AWS**

Ravi, a cloud administrator, is asked to let a GitHub workflow call Claude in the company's AWS account. He will not hand out a permanent key, and other repositories should not be able to use the same access.

Claude Code GitHub Actions authenticates to Amazon Bedrock with the OpenID Connect (OIDC) token GitHub issues to the workflow. Ravi builds the trust in AWS:

1. Add a GitHub OIDC identity provider with provider URL `https://token.actions.githubusercontent.com` and audience `sts.amazonaws.com`.
2. Create an IAM role trusted by that provider as a web identity, and attach the scoped Bedrock invocation policy.
3. Restrict the role's trust policy to the repository with a subject condition such as `repo:your-org/your-repo:*`.

He notes the role's ARN and saves it as the repository secret `AWS_ROLE_TO_ASSUME`.